Doctolib is a large European healthcare company that has been active since 2013. Anthropic's Claude Code case study of the company reports that it serves 580,000 health professionals and 90 million patients. For practitioners, the Doctolib platform organizes workflows through electronic health records, diagnostic support, prescription management and AI-powered clinical solutions. Its patient management tools cover scheduling, teleconsultation and practice operations.